At a car-rental counter, a kiosk assistant keeps its rules and the chat so far in a single piece of text. Under 0.x of the `anthropic` Python SDK it was sent as a Text Completions prompt:

```python
prompt = f"Answer only about rentals.{HUMAN_PROMPT} Do you have vans?{AI_PROMPT} Yes, two.{HUMAN_PROMPT} For how long?{AI_PROMPT}"
```

Version 1.x removes Text Completions and both marker constants, so the string must be split for `client.messages.create()`. Instructions that sat before the first `HUMAN_PROMPT` move to the `system=` parameter. The alternating `HUMAN_PROMPT` and `AI_PROMPT` sections turn into alternating `user` and `assistant` entries in `messages`:

```python
message = client.messages.create(
    model="claude-opus-5-6",
    max_tokens=256,
    system="Answer only about rentals.",
    messages=[
        {"role": "user", "content": "Do you have vans?"},
        {"role": "assistant", "content": "Yes, two."},
        {"role": "user", "content": "For how long?"},
    ],
)
```